What should a museum audio-guide company's setup tool do with a half-finished workspace? Its Admin API create request, sent in an organization using Enterprise Frontier Safeguards (beta) with customer-owned storage, returned `workspace_created_incomplete`, and the developer knows not to resend it, since a second create would make a second workspace.

The next step is in the response's message. Usually the message says to update the workspace, and the ID of the workspace to update is in `error.details.workspace_id`, so the tool can read it from there.

One branch belongs in the tool for a specific kind of organization. If the organization has Legacy Zero Data Retention (ZDR) and the message says to update the workspace, the tool shouldn't update it. It should archive that workspace and create a new one instead.